# Code review: an order-extraction module moving to version 1 of the Anthropic Python SDK

The module under review was written for `0.x`. `Order` is the team's class for structured output, and the tool runner is the beta helper `client.beta.messages.tool_runner()`.

```python
from anthropic.types.beta import BetaBase64PDFBlockParam

result = client.messages.parse(..., output_format=Order, stream=True)

runner = client.beta.messages.tool_runner(
    ...,
    compaction_control={"enabled": True, "context_token_threshold": 100_000},
)
```

**Import.** This alias is gone in version 1. Please switch to `BetaRequestDocumentBlockParam`, which lives in the same `anthropic.types.beta` module.

**`parse()` call.** This line would have crashed on `0.x` too, since `stream=True` never worked there. `parse()` is always non-streaming, and the argument has been removed from it and from `beta.messages.parse()`. If streaming is wanted, `messages.stream()` accepts the same output types, and the parsed value is on the final message.

**Runner.** `compaction_control=` and the `CompactionControl` dict configured client-side compaction, meaning that summarising the conversation took an extra client round-trip. Version 1 removed both. Server-side compaction, a beta, does the summarising inside the API. The 100,000-token threshold can stay, as it clears the 50,000-token minimum for the trigger. `pause_after_compaction` and custom `instructions` are available if more control is needed.

Suggested version:

```python
from anthropic.types.beta import BetaRequestDocumentBlockParam

with client.messages.stream(..., output_format=Order) as stream:
    for event in stream:
        ...
    order = stream.get_final_message().parsed_output

runner = client.beta.messages.tool_runner(
    ...,
    betas=["compact-2026-01-12"],
    context_management={
        "edits": [
            {"type": "compact_20260112", "trigger": {"type": "input_tokens", "value": 100_000}}
        ]
    },
)
```